**Q: Am I right that with the Zoom Video SDK for Web it's my app's job to show and remove participants' videos as things change?**

Yes. The Zoom Video SDK for Web is event-driven, so the application must listen for events and render or detach videos accordingly. The Video SDK Web reference in the partner-built Zoom plugin marks this point as critical. One required event is `peer-video-state-change`, which fires when another participant's video state changes:

```javascript
client.on('peer-video-state-change', async (payload) => {
  const { action, userId } = payload;

  if (action === 'Start') {
    const element = await stream.attachVideo(userId, VideoQuality.Video_360P);
    container.appendChild(element);
  } else if (action === 'Stop') {
    await stream.detachVideo(userId);
  }
});
```

The reference also requires listeners for `user-added`, `user-removed` and `user-updated`.